Three facts, each backed by a number and ordered by importance, make up the short summary near the top of a Business Pulse report. One sample line reads "Pipeline USD 128k weighted; two deals gone cold this week." Further down, the headings for Cash & Finance, for Revenue & Sales and for Pipeline each show their own status as a green, yellow or red marker. Both the ranked summary, titled TL;DR, and the per-heading statuses are specified in the output template for business-pulse, a skill in Anthropic's Small Business plugin.